Marta runs a small catering company and keeps orders, supplier costs and staff shifts in Google Sheets. She already uses Claude for drafting emails and wonders whether it can also work inside those spreadsheets.

The Claude marketplace lists a plugin for this purpose called Autosheet, described as an "Agent for Google Sheets work". Autosheet lets Claude run a specialized spreadsheet agent directly in Google Sheets. An agent, in this sense, is a process that inspects the spreadsheet, plans the steps, performs the work and reports back.

To get started, Marta opens the Autosheet page in the Claude marketplace and selects "Add to Claude". After that she describes what she needs in plain language and gives Claude the URL of the Google Sheet in question. The spreadsheet has to be one that she can edit.